Pointing a Messages API request at an already uploaded PDF keeps the payload small, but on Microsoft Foundry it depends on the deployment in use. Any Claude model there can process PDFs through the Messages API. For the specific case of a source that names the document by its Files API `file_id`, the model choice is not the thing to check. The deployment is, and it must be of the kind called Hosted on Anthropic.